**Handling Java conversion error messages safely**

Conversion errors arise in the Claude Java SDK when a structured outputs JSON response can't be converted to an instance of your Java class. The message embeds the JSON response so that the problem is easier to diagnose. As a result, anything sensitive in the response is also in the message. If your responses might contain sensitive information, either keep the message out of direct logging or redact the sensitive details first.